Versioning is not a feature of Claude Managed Agents (beta) environments, the sandbox configurations that sessions reference by ID. For an environment that is updated often, this leaves a bookkeeping job to the developer: maintain a record of each change. With that record, it becomes possible to tell which configuration a given session used, for example which `networking` or `packages` values were in place.